The accounts payable lead at a restaurant group notices that the payment software refuses to pay a supplier whenever the order, delivery record and bill disagree. No employee decides this. He asks how to describe it in the control documentation.

It is an automated control, which the audit-support skill in Anthropic's finance plugin defines as a control enforced by IT systems without human intervention. His case is three-way match automation, where the system blocks payment if the purchase order (PO), receipt and invoice don't match.

The skill's other examples help him find more. They are system-enforced approval workflows, duplicate payment detection that flags or blocks duplicate invoices, credit limit enforcement, automated calculations of depreciation, amortization, interest and tax, system-enforced segregation of duties, input validation through required fields, format checks and range checks, and automated reconciliation matching. A three-way match verified by a person is listed separately as a manual control.